**`notifications/subscriptions/acknowledged` on the stdio transport**

`notifications/subscriptions/acknowledged` must precede every other message of its `subscriptions/listen` subscription in the Model Context Protocol (MCP) 2026-07-28 specification. On stdio, every subscription shares one channel, so the specification defines that ordering per subscription ID and not per channel. Messages that belong to other subscriptions MAY be interleaved before the acknowledgment. The ID that the rule follows is the value of `io.modelcontextprotocol/subscriptionId`.